**Q: I always thought activating another `ant` profile logged out the old one. Is my admin credential gone after a switch?**

It's still there. Switching the `ant` CLI back to your earlier profile changes which profile is active, but the profile you used for the `org:admin` sign-in to your Claude Console organization keeps its credential on disk.

Whether to remove it depends on your next admin session. If you won't need the credential then, log out of that profile by name. For a profile called `admin`, run:

```bash
ant auth logout --profile admin
```

The command revokes that profile's tokens on the server and deletes the credential. Substitute your own profile name if you signed in under a different one.